# How to Get Nonprofit Pricing for Claude

These steps lead from an eligibility check to an account in Anthropic's Claude for Nonprofits program.

**Step 1: Check eligibility.** Nonprofit pricing is open to registered 501(c)(3) organizations and their international equivalents. K-12 schools qualify as well, both public and private. Certain mission-based healthcare providers are also eligible, including independent Critical Access Hospitals, Rural Emergency Hospitals, Federally Qualified Health Centers and Rural Health Clinics.

**Step 2: Count the seats.** The Team plan covers purchases of 2 to 150 seats, so at least 2 are needed. Organizations with up to 150 seats can start by verifying their status themselves, and larger ones can get help from Anthropic's team.

**Step 3: Find the applicable Team rate.** Two prices exist:

- "Nonprofit standard" costs $8 per user per month.
- "Nonprofit access" costs $3 per user per month and is for nonprofits based in low- or middle-income countries.

Usage limits apply at these rates. The figures leave out applicable tax, and Anthropic may change prices and plans at its discretion.

**Step 4: Get verified.** The route depends on the plan. For Team, complete the quick verification with Anthropic's partner Goodstack, which takes about 2–3 minutes. For the Enterprise plan, Anthropic's nonprofit sales team handles verification directly during the sales process.

**Step 5: Finish setup.** Once a Team application is approved, an email arrives for completing setup with the discount already applied.